`IMeetingRecordingController` drives raw recording in the Zoom plugin's C++ pattern for the Windows Meeting SDK. The code obtains it from the meeting service, confirms that `CanStartRecording(false, 0)` returns `SDKERR_SUCCESS`, calls `StartRawRecording()` and checks the result, then sleeps 500 milliseconds so recording can initialize.

```cpp
IMeetingRecordingController* recordingCtrl = 
    meetingService->GetMeetingRecordingController();

SDKError canStart = recordingCtrl->CanStartRecording(false, 0);
if (canStart != SDKERR_SUCCESS) {
    std::cerr << "[VIDEO] Cannot start recording: " << canStart << std::endl;
    return;
}

SDKError err = recordingCtrl->StartRawRecording();
if (err != SDKERR_SUCCESS) {
    std::cerr << "[VIDEO] StartRawRecording failed: " << err << std::endl;
    return;
}

std::this_thread::sleep_for(std::chrono::milliseconds(500));
```